**Or sign in with Claude.ai**

**Or sign in with Claude.ai** is the welcome-screen option in Claude Desktop for a user whose app still opens as before during a migration from a cloud provider to Claude Enterprise. The user first quits Claude fully, menu bar or system tray included, and reopens it. If no Claude Enterprise sign-in appears, they choose **Log out** from the account menu and click this option, and Claude restarts. Signing in to the company's organization on the same computer and the same Windows, macOS, or Linux user account brings in chats (now tasks), sessions, projects, and scheduled tasks. The cloud-provider work, called Claude (third-party), is unchanged.